**One gateway rewrite that invalidates all thinking**

Every preserved thinking block in a Claude API conversation can become invalid through a single rewrite in a forwarding layer. It happens when a library, proxy or gateway lifts a system message out of the conversation and merges it into the request's top-level `system` field. To avoid it, pass each `role: "system"` message along at the position the caller chose.